Rule design for a crypto organization on Tres Finance has to wait until the chart of accounts contains every account the rule engine requires. To find out whether it does, Claude lines up the existing accounts against the needed ones and reports the missing ones first, ahead of proposing any ERP rules. This check follows the inventory strategy decision and is called the account gap analysis, Step 2.5 in the TRES Finance plugin's `tres-erp-rule-suggestions` skill.